**We run a Glean-compatible backend. When I restrict a search to one app I get zero hits, though I'm sure the content is indexed. What should I try?**

Run the search again without the datasource filter. A datasource is the source app name used in filters such as `datasourceFilter` or `datasourcesFilter`. The Glean API reference in the enterprise-search skill, part of Anthropic's claude-tag-plugins repository, notes that a backend may use a different name for a source than real Glean does, so a filter on the standard name can match nothing. Backends may also expose additional internal datasource names, for things like wikis, ticketing and people directories. For these reasons the reference says to retry without the filter when a datasource filter returns nothing.